The webhook type `session.status_idled` tells your HTTPS endpoint that a Claude Managed Agents session has gone idle. It has two kinds of cause. Either the agent is awaiting input, which can be a tool approval, a custom tool result or the next message, or the session has paused at its session budget. There is one exception to plan for: when a session uses async tools, `session.status_idled` might not fire for a call that waits on you. The name belongs to the webhook namespace and differs from the SSE stream event `session.status_idle`.